Lena deploys her language-tutoring MCP server on a serverless platform that only routes requests under a path prefix. She can't put any file at the root of the domain, and she is considering a move to another host just so Claude can find out where users sign in.

She can stay where she is. A remote MCP server tells Claude where its protected resource metadata lives through the `resource_metadata` URL in the `WWW-Authenticate` header of its `401` response. That URL doesn't have to be on the MCP server's origin, and it can be any HTTPS location that serves the JSON document:

```http
HTTP/1.1 401 Unauthorized
WWW-Authenticate: Bearer resource_metadata="https://files.example.com/oauth-protected-resource"
```

This is the most reliable discovery path on serverless or edge platforms that can't serve `/.well-known/*` at the root. The status must be `401`, because Claude ignores the header on a `200`.